Replacing the agent identity signing key of self-hosted Claude Managed Agents on a schedule involves two waits. Servers hold off signing with the new key until it is published and all receiving MCP servers and gateways have obtained it. The previous key is not withdrawn from publication until the tokens signed with it have expired. The setting tied to keeping the earlier key published is `published_key_files`.